A product-design agency's developer wants token counts per claude.ai project for an internal leaderboard, and the request fails with a `400` although an ungrouped one succeeds.

In the Usage and Cost Analytics API on Claude Platform (beta), project breakdowns are restricted. Grouping or filtering by `claude_project_id` or by project tags works only for Claude Enterprise organizations that have access to project tags. Other callers, including Claude Console organizations, receive a `400` error instead of rows of `null`.

Check the organization type and its project tag access first. An eligible organization sends `group_by[]=claude_project_id` using a key with the `read:analytics` scope, plus the `anthropic-beta: analytics-usage-cost-2026-08-24` and `anthropic-version` headers. Keys created at a parent organization level follow separate rules. The project tag rules also apply when a request includes chat and session tags.